Before a translation agency lets its book-translation tool pick up paused chapters where they stopped, the vendor manager sends the developer two questions: how mature is this capability, and which contract covers it?

The capability is Resumable Messages on Claude Platform, which resumes a paused turn with follow-up requests. On maturity, the answer is beta. Requests use this beta header value:

```
resumption-2026-10-08
```

On the contract, Resumable Messages is provided under the agency's agreement with Anthropic, such as the Commercial Terms of Service, together with the Beta Services section of the Service Specific Terms. The developer can point the vendor manager to https://www.anthropic.com/legal/commercial-terms and https://www.anthropic.com/legal/service-specific-terms, and should describe the feature as beta in the internal approval form.